**I leave my computer awake overnight so my scheduled Cowork task fires. Still necessary?**

No. Scheduled tasks in Claude Cowork run in the cloud, on Anthropic's servers, so your computer doesn't have to be awake for them. They run even when none of your devices is online.

Check one thing before letting the machine sleep, though. A cloud session can read and write files in folders you've connected on your computer only while the Claude Desktop app is open on that computer. A scheduled task that depends on those local files can't reach them with the app closed. Scheduled tasks are available on desktop, web, and mobile.